An on-call engineer is debugging a store assistant that runs on the Messages API, and she needs to learn why a turn ended and what was logged. In Anthropic's anthropics/commerce-agents repository, the file to open is `turn.py` in the `commerce_common` package, which holds the Messages API turn helpers.

They include history compaction (earlier models), eager tool dispatch, tool-result blocks, usage, the model-call log record, and the stop reasons that end a turn.

Two names deserve a closer look. `StreamedRound` emits a round's `ui_partial` frames as it streams and gives an error result for unparsed input. `round_closes_turn`, for earlier models, ends the turn after a round of rendered components and the chips.

She checks the stop reasons and the model-call log record first. If the deployment uses an earlier model, she also reads `round_closes_turn`.